**Decision guide: how the use-case-triage skill handles a registry lookup and a red line**

The `use-case-triage` skill, part of the ai-governance-legal plugin in Anthropic's claude-for-legal repository, classifies a proposed AI use case as approved, conditional or not approved. Its reference point is the practice profile at `~/.claude/plugins/config/claude-for-legal/ai-governance-legal/CLAUDE.md`. That file holds the company's use case registry and its red lines, the things the company treats as an automatic no. Steps 2 and 3 of the skill give Claude four branches.

**If the registry has a directly matching entry,** Claude applies that entry.

**If an entry is similar but not identical,** Claude applies its classification and adds a flag: "This looks like [registered use case] — I'm applying that classification, but if the scope is meaningfully different, it may need its own assessment."

**If nothing in the registry matches,** the default is CONDITIONAL pending an AI impact assessment (AIA). Claude gives a preliminary read on risk and routes the user to the assessment. It adds the use case to the registry once classification is settled.

**If the use case triggers a red line,** Claude says so immediately. This check is Step 3 and comes before going any further. A red line counts as triggered even when the overlap is partial and even under a charitable reading of the proposal. The skill's wording for the reply is: "This use case touches [red line]. Your red lines treat this as an automatic no. If there's something different about this situation, that's a conversation for legal sign-off — not a triage call." Claude is told not to soften this outcome; the skill's own phrase is "If it's a no, it's a no."